**Post-incident review: the header was set, and Claude Opus 4.5 still did not interleave**

*Summary.* A log-analysis agent ran Claude Opus 4.5 through the Messages API on Microsoft Foundry (hosted on Anthropic). The team wanted interleaved thinking, meaning reasoning about each tool result before the next call. They added the beta header `interleaved-thinking-2025-05-14`, and no thinking appeared between tool calls.

*What was correct.* The header was the right one. Interleaved thinking has exactly one beta header, it belongs to the Messages API, and two models require it: Claude Opus 4.5 and Claude Haiku 4.5. The platform was also a valid choice, since Anthropic-hosted Foundry has beta support for the feature on Claude Opus 4.5, as does Claude Models on Google Cloud (Google managed).

*Root cause.* The team treated the header as a complete switch. A beta header gives access to experimental features and new model capabilities before they join the standard API, but for these two models there is a second condition. Claude Opus 4.5 and Claude Haiku 4.5 interleave only with extended thinking, and the requests were not using it.

*Fix.* The requests now use extended thinking along with the header.

*Open risks.* Extended thinking is deprecated, so this fix rests on a deprecated mode. A proposed move to Microsoft Foundry (hosted on Azure) is also on hold, because Claude Opus 4.5 is not listed for interleaved thinking there, in beta or otherwise.